**My analysis depends on a niche Python package. Surely Claude can just `pip install` it when it needs it?**

It can't download it. The Claude API's code execution tool runs everything in a secure, sandboxed container that has no internet access, so fetching packages at runtime isn't possible. Code that a model such as `claude-opus-5-6` runs there has only the container's pre-installed libraries available.

Before you design a workflow around a particular package, check whether it's among those pre-installed libraries. If it isn't, ask for a solution built on libraries that are. Data is a different matter from packages: your own files can reach the container if you upload them through the Files API and reference them with a `container_upload` content block.